When one control deficiency, or several combined, creates a reasonable possibility that a material misstatement of the financial statements will go unprevented or undetected on a timely basis, the classification that applies is material weakness. This is how Anthropic's audit-support skill, a SOX 404 compliance skill in the finance plugin of the knowledge-work-plugins repository, defines the term. The threshold it sets is a "reasonable possibility" of such a misstatement slipping through.